A volunteer at a library's career desk gets asked by patrons what a particular job search plugin for Claude actually contains. He wants an exact inventory before he mentions it to anyone.

Recruiter BFF, a free plugin in the Claude marketplace, includes eight skills, each handling one part of a job search. They are application-tracker, contacts, evaluate-role, find-jobs, interview-guide-engine, job-search-automation, job-search-setup and your-materials. As the listing describes them, job-search-setup starts the search from a resume, find-jobs scans for roles, and evaluate-role scores a posting. Applications are recorded by application-tracker, while contacts helps with people who can assist the search. Interview preparation belongs to interview-guide-engine, reminders and scheduled scans to job-search-automation, and resume and LinkedIn writing to your-materials.